When a field in an agent's build sheet changes, the `launch-your-agent` Claude Code skill updates the matching slot on the overview page by editing the existing HTML in place; the file itself is written once. Styling is held apart from that HTML. The project's CLAUDE.md, in the anthropics/launch-your-agent repository, says the styles are linked from the page and never inlined, and that they are copied into `my-agent/` one time as a sibling file named `overview.css`.